Melon is a plugin listed in the Claude marketplace under the tagline "Browse music charts & your personalized music picks". Once it is added to Claude, a user can explore a variety of Melon charts, receive music recommendations personalized to them, and discover their own listening habits, all in one place. The plugin also covers playback: songs can be played directly in the Melon app. Its listing notes that the service is currently offered in Korean only.